**`Argument list too long` on a Claude Code self-hosted runner**

`Argument list too long` is the error that ends a session at startup on a Linux runner in a Claude Code self-hosted environment (public beta, Team and Enterprise plans). It appears when a wrapper script, the executable the runner starts in place of the Claude Code binary, merges the prompt from Anthropic's control plane with its own text into a single `--append-system-prompt` argument and that argument reaches 128 KB. The runner's log then shows a line like this:

```text
Session <id> finished: failed — reason: child exited 126: /opt/wrapper.sh: line 9: /usr/local/bin/claude: Argument list too long
```